**Q: I'm fairly new to Data Studio and I'm struggling with the pickers at the top of my report. I want the date selector and dropdowns to change some charts and leave others alone. Can a Claude plugin help me set that up?**

The Data Studio Skills - Automations.app plugin in the Claude marketplace includes a skill aimed at this problem, named `data-studio-controls-date-filters`. It designs date ranges, dropdown filters and viewer controls, which are the elements a person reading the report uses to change what it shows. The stated goal of the design is that each of these affects the charts and data sources you intend it to affect.